Imagine a Claude application that must write short summaries for thousands of product reviews. One model can coordinate the job and hand the many summaries out to cheaper Claude models, so the high-volume part is billed at a lower price. In this common multimodel pattern on Claude Platform, the delegating model is the orchestrator. The lower-cost models that carry out the delegated bulk work are the workers.